**Q: With Claude managed agents I send my message, then open the stream to read the response, and the start of the run seems to be missing. What am I doing wrong?**

The order is reversed. A managed agent session's event stream on Claude Platform only delivers events that occur after it opens, so always open it first and send the kickoff message inside the `with` block. In the Anthropic Python SDK, with `client` as `anthropic.Anthropic()` and `session` from `client.beta.sessions.create`:

```python
with client.beta.sessions.events.stream(session_id=session.id) as stream:
    client.beta.sessions.events.send(
        session_id=session.id,
        events=[
            {
                "type": "user.message",
                "content": [
                    {
                        "type": "text",
                        "text": "Create a file in the temp directory, "
                                "count its lines, and report back.",
                    }
                ],
            }
        ],
    )
```

The parameter is the plural `events`, and it takes a list even for one message.